A developer at a theater ticketing company sorts Claude errors with a lookup table keyed on the type field of the error body. A refused project removal lands in the "fix your parameters" bucket, though the parameters are fine.

In the Claude Compliance API, `invalid_request_error` is the `error.type` of both 400 and 409 responses, so the type alone cannot separate them. HTTP 409 Conflict means the request was well-formed and authorized but clashes with the resource's current state, for example a classic project that still has chats attached. The status code is the signal, as in this Python sketch:

```python
def classify(status, error_type):
    if status == 409:
        return "resolve the conflict, then retry"
    if status == 400 and error_type == "invalid_request_error":
        return "bad request"
    return "other"
```

Editing the parameters will not clear a 409. The resource's state has to change first.